When an agent needs up-to-date documentation about the Claude API, the preferred route is a set of four MCP tools: `search_docs`, `get_doc`, `get_navigation` and `get_api_endpoint`. Fetching docs pages over the web is the second choice, reserved for sessions where these tools are missing or a call to one fails. All four tools come from the Claude Platform docs MCP server.